For setting up and managing email campaigns in Poptin with Claude, the Claude marketplace (claude.com/marketplace/plugins) lists a bundle of 14 AI agent skills. One condition applies before using them: Poptin must be connected on its own, because the bundle is marked as instruction-only, meaning that it supplies instructions for the agent rather than the connection. The plugin that packages these 14 skills is named Email Campaigns - Automations.app.